On Monday a theater chain signed off on spending for 150 test cases at 2 repetitions each for its Claude-powered box-office assistant. By Wednesday the developer wants a third repetition to steady the scores, and he assumes the approval stretches that far.

It doesn't. The cost estimate for an eval of a Claude API app rests on the formula `N cases × R reps × C`, with C as the cost per case. The N and R in the accepted formula are exactly what gets run. A change to either count means working out the estimate again and presenting it for approval, so moving from 2 reps to 3 needs a fresh figure.

One more step follows the full run. Wherever the projected cost was written down, such as a planning note or a ticket, the developer replaces it with the measured cost.